Pull requests are refused under the Claude Console's default Allowed events setting, Only push, so it has to be changed to Any event. Leaving the Repository field empty is a mistake of another kind: the rule would then match all of the owner's repositories. Enter just the repository name, supply the owner and its numeric ID (`<owner-id>`), and leave Branch / ref empty. Those are the field values for the per-repository rule made when setting up workload identity federation for the Claude Security Plugin's GitHub Action.